Sofia builds user interfaces and has a long routine for confirming that a change works from start to finish. She wants Claude to follow it and would like the quickest way to get it out of her head.

In Claude Code, the most common way to encode repetitive steps into a verification loop, a cycle where Claude checks and attempts to fix its work, is to write them as a skill. According to Delba de Oliveira's July 22, 2026 article, the fastest way to create a skill is to install the skill-creator plugin and let Claude interview you. The article's example prompt matches Sofia's job:

```
/skill-creator Create a skill for verifying frontend changes end-to-end. Interview me about my workflow.
```

She installs the plugin, enters that line, and answers Claude's questions about her workflow. Hand-writing a markdown file in `.claude/skills/` is the alternative.